An `anthropic_beta_organization_webhook` endpoint, created with the Anthropic Terraform provider, can begin receiving deliveries as soon as it exists. A delivery is the signed request sent to the endpoint's HTTPS URL for a subscribed event. The receiver cannot verify these requests until the endpoint's signing secret has been regenerated with the API and stored, because Terraform does not store the secret.